`WebFetchTool20250910` is a web fetch tool definition in the Claude Messages API, with `type: "web_fetch_20250910"` and `name: "web_fetch"`. The optional `allowed_domains` and `blocked_domains` lists name domains to allow or block fetching from. `max_uses`, minimum 1, is the maximum number of times the tool can be used in the API request. Citations for fetched documents are disabled by default and configured with `citations`. The `url_sources` option sets which sources contribute to the URLs the tool may fetch, and omitting it means every source.

```json
{
  "type": "web_fetch_20250910",
  "name": "web_fetch",
  "max_uses": 1
}
```